**Q: I just created a repo with a single commit. I figured ultrareview can't work without history to compare against. Right?**

On Claude Code v2.1.277 or later, it can. A first commit has nothing earlier to compare with, so ultrareview, the research preview cloud code review started with `/code-review ultra`, reviews every file in that commit after you confirm in the launch dialog. The usual size limits apply: by default 500 changed files and 8,000 changed lines, values that can change.

Because that confirmation is required, the `claude ultrareview` subcommand and `claude -p` both refuse a first commit and point you to an interactive session. Untracked files also cause a refusal, which tells you to `git add` the ones you want reviewed.